Noor's proofreading feature at a publishing startup sometimes misses errors, and her first instinct is to switch Claude models. She wonders whether a smaller change should come first.

The Building blocks README in Anthropic's `anthropics/cwc-workshops` repository says so: "Effort is the dial to reach for before you reach for a different model." Effort is generally available, and its levels include `low` and `high`.

The workshop's fifth program shows the trade-off on one model. It runs one prompt containing five planted mistakes at `low` and again at `high`:

```bash
python 05_effort.py
```

Each header line reports seconds and output tokens, and Noor checks whether `low` missed anything on her run. To compare another pair, she edits `LEVELS` to the suggested values and reruns the file:

```python
LEVELS = ("medium", "xhigh")
```